**Decision guide: which Claude Code 2.1.359 changes reach your provider?**

Some improvements in Claude Code 2.1.359 (January 5, 2027) were tied to the provider that serves the model. Find the case that matches your setup.

**You run on Bedrock, Vertex AI, Foundry, or a gateway that you sign in to, and you collect OpenTelemetry metrics.** The cost and token metrics began naming your own plugins and skills. Decide whether you want those names:

- To have the names in the metrics, don't set the variable below to `0`.
- To hide them, set:

```
OTEL_LOG_TOOL_DETAILS=0
```

**You run on Bedrock, Vertex or Foundry with many skills.** When the skill list is long, descriptions are shortened to fit. Earlier versions dropped them. This change was reported for those three providers, and gateways were not listed for it, unlike the metrics change.

**You run long research turns on a third-party provider.** After a turn has used up its limit of web searches, searches come back over time.

**You have Claude read web pages or YouTube links.** WebFetch, the tool that retrieves a page for Claude, began including a page's authors and dates. For a YouTube video it includes the channel, date, length and description. No provider condition was attached to this improvement.

A team on Vertex AI that keeps a long skill list, collects cost metrics and asks Claude to research a topic is affected by all four items.